To prepare Claude for a public Slack channel that it isn't in yet, an admin starts with a search for that channel, then sets Claude up for it. The settings apply at a later moment: when someone in Slack adds Claude to the channel. The search covers any public channel, whether or not Claude has joined, and it is found in the admin settings of Claude Tag, as a beta feature announced on Oct 20, 2026.